To keep Claude Opus 5.6 from overlooking a decision delivered during an agentic loop, the application says up front where the text came from. On the Claude Messages API, an application-supplied decision appended after the tool-result `user` message could read:

```json
{"role": "system", "content": "This app received the following while you were working. Decision: keep the existing function names."}
```

When the words are the user's, the opener becomes "The user sent the following message while you were working." Handoff notes carry the same risk of being ignored. These two openers are the introductory lines for mid-conversation system messages on Claude Opus 5.6.